A helper function that validates entries in a Claude Messages API `tools` array should permit more than six keys on the entry that connects an executor model to an advisor model. The six are that tool's own parameters: `type`, `name`, `model`, `max_uses`, `max_tokens` and `caching`. Because every tool definition can also carry `strict`, `defer_loading`, `allowed_callers` and `cache_control`, those four generic properties are valid on the beta advisor tool (`advisor_20260301`) too.